# Deleting a Claude Enterprise organization after a move to 3P

Organization deletion in Claude Enterprise is requested by the Primary Owner, who sends the request to Anthropic Support. After a move to Claude Desktop on 3P (Claude Desktop on a third-party provider), other steps come first. Before closing anything, admins confirm with their Anthropic account team which domain and SSO (single sign-on) settings the new deployment still relies on. Then they talk to that team about ending the plan.